**Q: How does my server know a verdict request really came from Claude, and where can I look up the key for that later?**

Claude Enterprise Inference hooks sign their requests. Your AI security server checks the signature on every request it receives, including the connection test, using your organization's webhook signing secret.

There is no place to look it up later. The secret is generated the first time you save the endpoint and is revealed once, so copy it into secure storage before clicking **Next**. A lost secret can't be retrieved; rotating it is the only remedy. If the organization has no secret at all, **Test connection** returns "Signing secret required", because the test would be sent unsigned. Click **Generate secret** under **Request signing**, then run the test again.